**I assumed a budget on a Claude Managed Agents session only warns me when spend gets high, and the agent carries on. Is that how it works?**

No, it is a hard cap, not a warning. Anthropic's August 7, 2026 announcement describes a session budget as a cap on spend at list rates. Once a session reaches its budget, it pauses instead of starting new model requests, and the stop reason is `budget_reached`. That value tells you the pause came from the spend limit. Watch the units when you set the cap: the budget's amount is given in cents, so "500" means $5, not $500.